**How to build a scheduled Zoom Team Chat alert that posts as a user**

This how-to follows the scheduled alerts example in the team-chat skill of the Zoom plugin, a partner-built Claude plugin in the anthropics/knowledge-work-plugins repository on GitHub. The example lives at `partner-built/zoom-plugin/skills/team-chat/examples/scheduled-alerts.md`. It describes two common approaches: the Team Chat API, which sends as a user, and the Chatbot API, which sends as a bot. The steps below cover the first of these.

1. **Let cron trigger the job.** Cron is a scheduler that launches a task at fixed times, and its trigger is what begins each run.
2. **Refresh the user token.** The alert goes out under a user's identity, so the job refreshes that user's token before sending anything.
3. **Send the message to a channel.** With the refreshed token, the job posts the alert to a Zoom Team Chat channel.

The skill attaches two warnings to scheduled alerts, and both bear on this sequence.

The first concerns the credential handled in step 2: "Don't store tokens in plaintext." Wherever the job keeps its tokens between runs, they should not sit there in readable form.

The second concerns step 3. The cron job should be idempotent, which means that running it more than once has the same effect as running it once. The skill gives the reason directly: avoiding duplicate messages. If the job happened to run twice for one scheduled alert, the channel should still end up with a single copy.